The cloud environment is the recommended starting point in Claude Managed Agents (beta) for anyone new to the product or unsure which environment to pick. Anthropic runs an isolated container for each session, with common languages and tools installed, and the quickstart uses this option. The alternative, a self-hosted sandbox that you run yourself, is the right choice only if tools must run on infrastructure you control.